`title` is a string option in the TypeScript Agent SDK that sets the display title for a session, and it is `undefined` by default. It does not override an existing name: when you resume through `resume` or `continue`, the title persisted with the resumed session takes precedence. Retitling a session that already exists is the job of `renameSession()`.

```typescript
import { query } from "@anthropic-ai/claude-agent-sdk";

const result = query({
  prompt: "Draft the upgrade plan",
  options: { title: "Dependency upgrade" },
});
```